Cloudflare Workers, Vercel Edge Runtime and Nitro are all supported runtimes of the Anthropic TypeScript SDK, the `@anthropic-ai/sdk` library for the Claude API. Among these three, only Nitro carries a minimum version, which is v2.6. Developers interested in a runtime environment that the SDK does not list can open an issue, or upvote an existing one, at github.com/anthropics/anthropic-sdk-typescript.